The stream ID and the HMAC signature both travel as headers when the signaling WebSocket, the control connection of Zoom RTMS, is opened. In the low-level RTMS connection example from the Zoom plugin in Anthropic's knowledge-work-plugins repository, the socket address is the webhook's `server_urls` value, and the options passed to `new WebSocket` are:

```javascript
{
  headers: {
    'X-Zoom-RTMS-Stream-Id': rtms_stream_id,
    'X-Zoom-RTMS-Signature': signature
  }
}
```

So `rtms_stream_id` goes in `X-Zoom-RTMS-Stream-Id` and `signature` goes in `X-Zoom-RTMS-Signature`.